Firefox is the one browser whose saved logins can be brought into Claude Cowork on all three desktop platforms: macOS, Windows and Linux (beta). Chrome and Edge logins can be brought over on macOS, while Windows and Linux (beta) support Firefox. Safari logins can't be transferred at all. These limits apply to the "Import cookies" option of the built-in browser, the browser in the Claude Desktop app that Claude uses for Cowork web tasks.